**Error codes of Delete Skill Version**

`claude_code_key_creator_not_member` and `organization_on_hold` are error codes that the Claude API's Delete Skill Version endpoint (`DELETE /v1/skills/{skill_id}/versions/{version}`, beta API reference) can return. Each comes with HTTP status 400. The code is the value of `error.details.error_code` in the response body. Like any method of the API, this endpoint can also return the general HTTP errors.